**Cleaning up after a participant leaves a Zoom Video SDK web session**

When someone leaves a session, removing their interface elements is only part of the cleanup shown in the Zoom plugin's event-handling guide for the Zoom Video SDK for Web. The departed participant's video is detached as well, by passing their `userId` to `stream.detachVideo` and chaining a `catch` with an empty function. Both steps sit inside a loop over the departing users, in the handler for the `user-removed` event.

```javascript
client.on('user-removed', (payload) => {
  payload.forEach(user => {
    removeParticipantUI(user.userId);
    stream.detachVideo(user.userId).catch(() => {});
  });
});
```